**400 on a workspace role change. Which specific code should I check for?**

*Claude API, updating an existing member. I figured a 400 had nothing more to tell me than "bad request."*

Read the response body, because it may hold a more precise code. The Claude API's Update Workspace Member endpoint (`POST /v1/organizations/workspaces/{workspace_id}/members/{user_id}`), which sets a user's new workspace role, can return the error code `workspace_member_limit_exceeded` with HTTP status 400. You find that string as the value of `error.details.error_code` in the response body.

The endpoint can also return the general HTTP errors that apply to every method, so compare `error.details.error_code` with `workspace_member_limit_exceeded` instead of inferring the code from the status number alone.